The Model Context Protocol (MCP) and Agent Skills are the standards that builders use to create a connector or plugin for the Claude Marketplace. Anthropic calls them "the open standards pioneered by Anthropic." In the marketplace announcement of September 23, 2026, this was the path offered to companies building for teams that use Claude, one of three ways to be listed.